An organization that wants every Claude Code plugin to come from one approved marketplace can enforce that in its managed settings. The administrator describes the marketplace with a `source` of `"github"` and a `repo` such as `acme-corp/approved-plugins`, then makes it the only entry in an array in `managed-settings.json`. The key holding that array is `strictKnownMarketplaces`:

```json
{
  "strictKnownMarketplaces": [
    { "source": "github", "repo": "acme-corp/approved-plugins" }
  ]
}
```